**Q: I just installed the regulatory-legal plugin and ran policy-diff, and every single requirement came back as "no policy match". We definitely have policies! What happened?**

A: Check whether your policy library index is empty. The `policy-diff` skill in claude-for-legal reads that index from `~/.claude/plugins/config/claude-for-legal/regulatory-legal/CLAUDE.md`, and when the library there is empty, it tells Claude to flag every requirement as "no policy match" by default. Claude should also append a note explaining that the empty library is why each requirement appears as a new-policy gap. To fix it, add your policies either by editing that CLAUDE.md file or by running:

```
/regulatory-legal:cold-start-interview --redo
```

Then re-run the diff so the requirements can be matched against your real policies.